**When console settings apply on a device that also has a profile**

A Claude Desktop device can have a managed profile (a macOS configuration profile, Windows registry policy, or Linux managed settings file) and still follow the Enterprise Admin Console. In the simplest case the console decides the settings, apart from those keys that the app reads from the profile and from nowhere else. This case holds when everything the profile sets belongs to the group called app-behavior keys. A profile containing any other key falls under different rules.